**Q: When does it make sense to go one notch above `high` on Claude Fable 5.2? We have one brutal, long-running refactoring agent I'm wondering about.**

The effort level above `high` is `xhigh`, and your agent is the right type of candidate. On Claude Fable 5.2, `xhigh` is meant for your hardest long-running coding and agentic work, on the condition that you've measured a gain from it.

Keep expectations modest. On Anthropic's internal coding evaluations, `xhigh` raised scores only slightly while using many more tokens. Run the refactoring agent at both `high` and `xhigh` against your evals and compare results along with token use. If you can't measure an improvement, leave the agent at `high`.